**Support thread: "Anthropic's token endpoint only says Authentication failed"**

**Developer:** My Compute Engine script uses Workload Identity Federation (WIF) to get a Claude API access token. It fetches a Google identity token and exchanges it at `POST /v1/oauth/token`. I get a `401` `authentication_error` with the message `Authentication failed` and no detail. This is my fetch:

```text
GET http://metadata.google.internal/computeMetadata/v1/instance/service-accounts/default/identity?audience=https://api.anthropic.com
Metadata-Flavor: Google
```

**Platform engineer:** That response is opaque, so reading it more closely won't help. The deny reason is recorded in the Claude Console on the authentication history page, `https://platform.claude.com/keys/workload-identity?tab=history`. I also see a likely cause: your URL has no `format=full`. A token without the `email` claim is the most frequent Google Cloud-side reason for a failed exchange, and `format=full` is what makes the metadata server include the claim.

**Developer:** How can I see what the token contains?

**Platform engineer:** Run this on the instance itself. It requests the full format and decodes the payload:

```bash
curl -sS -H "Metadata-Flavor: Google" \
  "http://metadata.google.internal/computeMetadata/v1/instance/service-accounts/default/identity?audience=https://api.anthropic.com&format=full" \
 | jq -rR 'split(".")[1] | gsub("-";"+") | gsub("_";"/") | @base64d | fromjson'
```

Compare three claims. `iss` should be `https://accounts.google.com`. `email` should equal the address in your federation rule, the Anthropic resource that decides which tokens are accepted. `aud` should be `https://api.anthropic.com`, the same string that appears in your `audience` query parameter and in the rule's `match.audience`.

**Developer:** With `format=full` the `email` claim shows up, and all three agree.

**Platform engineer:** Then add `&format=full` to the script's URL and run the exchange again.